A figure such as 99.6% for Claude Opus 5.6 in Spanish is not a raw accuracy. It says that the model's Spanish result is 99.6% of its own English result, with English fixed at 100% for each model by definition. Anthropic measures these relative figures zero-shot, meaning without worked examples in the prompt. The test is Global-MMLU, a 42-language extension of the Massive Multitask Language Understanding (MMLU) test set.